"Your Work Through the Lens," an exercise in the Creative Value Lens lesson of Claude Academy's AI Fluency for Creative Work course, continues after learners have rated three of their own pieces for Expression, Connection and Distinctiveness. Two steps follow. Learners hunt for one mismatch between what they value and what their audience or market values, and they rehearse one trade-off in which pushing one dimension harder would cost another.